The final effort re-sample closes an eval-driven cost-reduction search for a Claude-powered app as Step 5. It follows the prompt climb and, where the Step 4 re-probe promoted a cheaper model-and-effort pairing, that promotion too. Effort is sampled again around the chosen point at n>=3. The run serves as the pre-registered joint confirm of the full (model, prompt, effort) configuration, uses held-out cases if any exist, and produces the number to report.